Two developers at a freight rail operator disagree over whether their employee-only maintenance log summarizer can now call a model that used to refuse its requests. Neither can settle it from memory.

One request answers it. Their internal use organization has Legacy zero data retention (Legacy ZDR), and the company applied, through the application for Enterprise Frontier Safeguards (in beta), for a data retention exemption covering Covered Models, the models that require data retention. From a Legacy ZDR workspace in that organization, they send a request to a supported Covered Model. If it succeeds, the exemption is in place. A data retention error has two possible causes: the organization lacks the exemption, or the exemption doesn't support that model. The check applies on Claude Platform, Claude Platform on AWS, and Claude Models on Google Cloud (Anthropic managed).